While connecting an airline's crew-briefing generator to the Claude API, an engineer tries to play it safe. She plans to give Anthropic both a link to her identity provider's public keys and a pasted copy as a fallback.

Workload Identity Federation (WIF) takes one source per issuer. At issuer registration, the `jwks` field controls how Anthropic obtains the public keys (the JWKS) that verify JWT signatures, and its `type` picks one of three shapes:

```json
{ "type": "discovery", "discovery_base": "https://..." }
{ "type": "explicit_url", "url": "https://..." }
{ "type": "inline", "keys": [...] }
```

`discovery` is the default, and its `discovery_base` is optional. The companion fields belong to their own type and are mutually exclusive, so `url` and `keys` cannot be combined. If her issuer serves TLS from a private certificate authority, `discovery` and `explicit_url` both accept an optional `ca_cert_pem` string.